**Decision guide: which parts of a self-hosted Claude Managed Agents install depend on your cluster**

The install procedure for self-hosted Claude Managed Agents takes an empty Google Kubernetes Engine (GKE) cluster as its starting point. On another kind of cluster the sequence of steps stays the same, with the Helm charts `cma-server` and `cma-sandboxes` on the cluster and PostgreSQL outside them. The cluster prerequisites and a few chart values change. Three decisions follow from the cluster you pick.

**1. How does the cluster meet the requirements?** Kubernetes 1.30 or later is the minimum. The other requirements have named GKE answers:

| Requirement | On GKE |
|---|---|
| Agent Sandbox controller | Agent Sandbox add-on |
| Nodes that run gVisor | GKE Sandbox node pool |
| Network plugin that enforces NetworkPolicy | Dataplane V2 or Calico |

**2. Which architecture do the nodes use?** You build `cma-server-image`, `cma-dispatcher`, and `cma-sandbox` yourself, and the `PLATFORM` variable must be the architecture of the nodes. `TAG` is the release's version, which follows the `v` in the release archive's name, and both charts expect it as the image tag. The sandbox build looks like this:

```bash
REGISTRY=us-docker.pkg.dev/my-project/cma
TAG=1.2.3
PLATFORM=linux/amd64
docker buildx build --platform "$PLATFORM" -t "$REGISTRY/cma-sandbox:$TAG" --push kubernetes/sandbox
```

**3. What is the address of the cluster's API endpoint?** This install lets sandboxes reach the public internet. An API endpoint usually has a public address, which puts it within their reach. Listing the address under `egress.clusterCIDRs` in the sandboxes chart's values blocks it. On GKE, this command prints the address, with your cluster's name in place of `my-cluster`:

```bash
gcloud container clusters describe my-cluster --format 'value(endpoint)'
```